Reading an organization's usage calls for a different credential than sending Claude a message, although in both cases the credential on the request tells the API who the caller is. To send the message from a Claude Console (`platform.claude.com`) account or organization, pick among a Developer API key, App Attest, Workload Identity Federation and CLI sign-in. Usage reads, member invitations and similar organization management go through Admin API keys and tokens.